One benchmark is a poor predictor of how much faster a Claude agent will get on another workload. The typical task shortened by just 7% on Anthropic's internal physics set and by 14% on HLE, whereas the median DRACO research task shortened by 47% with cost down 60% (one Claude Opus 5.5 agent, `medium` effort). All three results came from showing the model elapsed time and saying that time matters. A bigger saving in time and cost was available from `low` effort, which gave up more score.